**Q: I locked down `allowedEgressHosts` in Claude Desktop, so web search is restricted to those sites now, right? Also, Claude finds pages but can't open them.**

The first part is mistaken. In Claude Desktop on third-party (3P), `allowedEgressHosts` places no limit on web search. That holds whether your inference provider runs the search or the built-in `websearch` server does.

The allowlist does matter for Web Fetch, the tool that retrieves the contents of a URL, which would explain your second symptom. For the agent to fetch pages that a search turns up, add those pages' hosts to `allowedEgressHosts`, or open public pages to Web Fetch.